**Q: I set a task budget on my Claude request. Is it always carried over when the server falls back to another model?**

Not always. A task budget (`output_config.task_budget`) tracks tokens across contexts. With the `server-side-fallback-2026-07-01` beta header on the Claude Messages API, a `fallbacks` entry that leaves out `task_budget` uses the request's budget only when the fallback model accepts a task budget of that size. The attempt runs without a task budget if the request sets none, if the model doesn't accept it, or if the entry sets the field to `null`:

```json
{
  "fallbacks": [
    {"model": "<substitute model>", "output_config": {"task_budget": null}}
  ]
}
```